**Q: I've used Kanban tools for years. What does the board in Canopy, the app specified in Anthropic's re:Invent 2025 coding agent demo, actually support? I assume each project gets one board for now?**

That assumption matches the plan: multiple boards per project are marked as a future feature in the Canopy build plan of the archived riv2025-long-horizon-coding-agent-demo repository. The board it specifies lets users drag cards between columns and reorder them within a column. Columns have WIP (work-in-progress) limits that trigger a visual warning. Quick filters narrow the cards by assignee, type or priority, and swimlanes group them by assignee, epic or priority. A board filter also switches between showing only the sprint's issues and all of the project's issues.